**Q: I assumed ThunderPhone through Claude only handles incoming calls. Is that right?**

That's mistaken. ThunderPhone's agents both answer and place real calls, and the ThunderPhone connector for Claude can place outbound calls and run calling campaigns. Campaigns come with pause and stop controls, so you can halt one that is under way. One condition applies before you dial anyone: ThunderPhone's listing in the Claude marketplace states that "Outbound calling requires consent from the people you call." The listing also says that starting a campaign needs a second confirmation step, whereas pausing or stopping one never waits.